**Q: I think deleting a Zoom meeting over the API gives back a 204 with no body. Is that right?**

Yes. The partner-built Zoom plugin's meeting-lifecycle example says a successful DELETE returns 204 No Content. The request goes to `https://api.zoom.us/v2/meetings/{meetingId}` with a Bearer token:

```bash
curl -X DELETE "https://api.zoom.us/v2/meetings/93123456789" \
  -H "Authorization: Bearer ACCESS_TOKEN"
```

Because there is no content to return, the example's Node.js `deleteMeeting` function reports success as a boolean based on the status code:

```javascript
// DELETE returns 204 No Content on success
return response.status === 204;
```

The function parses JSON only on failure, when `response.ok` is false and it needs the error message. A call looks like `await deleteMeeting(accessToken, 93123456789)`.